Anthropic's financial services guide to building autonomous AI agents recommends defining clear success metrics for an agent pilot, so that success is both measurable and achievable. It offers three examples of such metrics: 85% accuracy on defined tasks, 50% time savings, and positive user feedback. The guide presents these figures as illustrations of targets an institution might set during Phase 1 of its roadmap, "Prove value with a pilot."